**MCP extension identifier**

The extension identifier is the unique name of a Model Context Protocol (MCP) extension, which is an optional addition to the MCP specification. It has two parts separated by a slash, a vendor prefix and an extension name:

```
{vendor-prefix}/{extension-name}
```

One example is `io.modelcontextprotocol/oauth-client-credentials`. Identifiers obey the same rules as MCP `_meta` keys, and the prefix is mandatory.